Trusting an agent to stay within the task it was given is not a sufficient safeguard for a Claude Managed Agents (beta) deployment that reaches external sites. The agent may act in ways the developer did not ask for, and a refused request can be followed by a retry that takes another approach. Real limits come from configuration: network settings such as `limited` networking with `allowed_hosts`, and permission policies on the agent's tools.